**Q: Brand-new customer finished linking, but requests billed to them return `user_profile_not_billable`. They created their organization mid-approval. What's missing?**

Check whether that organization has billing set up. In Linked billing (beta, part of Claude Platform OAuth), an account that belongs to no Claude Platform organization is offered **Set up Claude Platform** on the approval page. That option opens the Claude Console so the person can create an organization, then brings them back to the approval. Creating the organization isn't enough for your app's usage to be billed to it: until it has billing set up, requests billed to it get `user_profile_not_billable`. Ask the customer to finish setting up billing for the new organization.